Lena maintains a nightly script that copies her university's claude.ai add-on catalog into an internal directory, refreshing only the entries whose timestamp moved. Last week an administrator changed who gets one add-on installed automatically, and the script missed it.

The cause is how `updated_at` works in the Plugins API for Claude Enterprise organizations. On a `BetaPlugin` object it is an RFC 3339 date-time, such as `2026-03-14T09:26:53.589793Z`. It moves when the served version (the one claude.ai gives members) changes, including when an unpinned Plugin is pinned to the version it already serves. Normally it also moves on a new version. A change to the Plugin's installation settings or shares does not move it. Lena keeps `updated_at` for spotting version changes and compares `organization_installation_preference` with her stored copy to catch changes to the organization-wide setting.